**I assumed that `analytics.summaries` and `analytics.users` in the Anthropic TypeScript SDK were two names for the same data. Are they interchangeable?**

They are separate resources with different endpoints and different return types. `client.organization.analytics.summaries.list({ ...params })` requests GET /v1/organizations/analytics/summaries, and its result is an `AnalyticsSingleDayActivitySummariesPageCursor`. `client.organization.analytics.users.list({ ...params })` requests GET /v1/organizations/analytics/users, and its result is an `AnalyticsUserActivitiesPageCursor`.

```ts
const summaries = await client.organization.analytics.summaries.list({ ...params });
const users = await client.organization.analytics.users.list({ ...params });
```

What the two calls share is their shape: each is a GET request that takes one params object and returns a page cursor type.